Two sources of noise bother Raj, a data engineer using Claude Code in a shared monorepo: the instruction file at the top of the repository and a neighboring team's folder of rules. His teammates rely on both, so the change must affect only his own machine.

He can list both in the `claudeMdExcludes` setting, which skips instruction files by path or glob pattern. Putting it in `.claude/settings.local.json` keeps the exclusion local:

```json
{
  "claudeMdExcludes": [
    "**/monorepo/CLAUDE.md",
    "/home/user/monorepo/other-team/.claude/rules/**"
  ]
}
```

The first pattern skips the top-level CLAUDE.md, and the second skips the other team's rules directory. Claude Code compares the patterns with absolute file paths, so Raj adjusts them to his checkout. An organization's managed CLAUDE.md can't be excluded this way.